A project-scoped install may leave a plugin unable to read documents stored elsewhere, such as in Downloads, Documents or Dropbox. To raise that limit before orientation begins, Anthropic's ai-governance-legal plugin (claude-for-legal repository) has its `cold-start-interview` skill direct Claude to look at the working directory. When it sits inside a project, the user gets a single heads-up and must choose before setup proceeds: stay project-scoped and move files in, or stop and install user-scoped as QUICKSTART.md describes. Nothing is said when the working directory is the user's home directory.